`budget_tokens` sets a target, not a strict cap, for how many tokens Claude uses for thinking. It is part of legacy manual extended thinking in the Claude API (`thinking: {"type": "enabled", "budget_tokens": N}`), which models such as Claude Haiku 4.5 and Claude Opus 4.6 support and which returns a 400 error on Claude 4.7 and later models. The budget is measured against the full thinking. The summary that appears in the response's `thinking` block is not what the budget applies to.